**Router step must always pick one of my tools, never answer in plain text. OK on Claude Sonnet 5.6?**

Not reliably, if you enforce it through a request setting. Requiring the model to call a tool is known as forced tool use, and a request to Claude Sonnet 5.6 (`claude-sonnet-5-6`) that uses it can come back with a 400 error. It belongs to the same group as prefill and sampling parameters, two other settings that can trigger a 400 on this model. Agentic tool use remains a typical use of Claude Sonnet 5.6; the risk lies in the forcing setting. The migration guide has the details: https://platform.claude.com/docs/en/models/sonnet-5-6/migration-guide#request-requirements.